**Q: We pull schemas from an OpenAPI spec into a Rust service. Some rules in them aren't accepted by Claude's structured outputs, and I'd hate to delete that information. Options?**

Pass the schema through `anthropic::json_schema::transform()` before you send it. This function in the Claude Rust SDK takes constraints that the structured outputs API does not support, `minimum` being one, and moves them into the field descriptions. The rule then travels with the field as descriptive text instead of as a schema constraint.

The general requirements for a raw schema still describe what you send. Every object needs `additionalProperties` set to `false`, unsupported features return a 400 error, and keywords outside JSON Schema, such as OpenAPI's `nullable`, should be removed. The finished schema goes into `JsonOutputFormat::new(...)` and onto the request with `.output_config(OutputConfig::new().format(format))`.